**Both cache counts show 0**

A Claude API request carries a `cache_control` marker, Claude replies normally, yet `usage` reports 0 for `cache_creation_input_tokens` (tokens written) and 0 for `cache_read_input_tokens` (tokens read). That is what happens when the text from the start of the request through the marked block is too short to cache. Prompt caching is meant for long text, and the threshold depends on the model: Claude Opus 5.5 needs 512 tokens, while some older models need as many as 4,096. This per-model threshold is the minimum prefix length.